**Database restore: effect on pause requests and forced stops**

A database restore returns a self-hosted Claude Managed Agents server to a backup, and any pause request or forced stop that is newer than that backup is lost. The agents affected can then work again. For example, if the backup predates the moment you paused a misbehaving agent, restoring it removes that pause even though nobody sent an unpause request.